Fatima's research agent at an engineering firm loads all 300 tool definitions on every turn. She set `ENABLE_TOOL_SEARCH` to `true`, with no result. Then she spots another variable in the shared container image: `CLAUDE_CODE_DISABLE_EXPERIMENTAL_BETAS`.

That variable explains the symptom. In the Claude Agent SDK, setting `CLAUDE_CODE_DISABLE_EXPERIMENTAL_BETAS` keeps tool search off, so the agent doesn't discover and load tools on demand. A developer can't override it by setting `ENABLE_TOOL_SEARCH` herself.

The route around it belongs to the organization. On Claude Code v2.1.227 or later, an organization can keep tool search on under this variable through managed settings, depending on how its users sign in and connect. Fatima's next step is to ask her administrator about that managed setting, after confirming that the image has v2.1.227 or later.